The QA shelf at a company making a stargazing guide holds phones, a headset, and several Macs on assorted system versions. The lead wants to add Claude-written explanations of the night sky through Apple's Foundation Models framework and needs to know which machines can build and run the feature.

Claude for Foundation Models, the beta Swift package for this job, sets two requirements. The build tool is Xcode 27, in beta. The operating system is iOS 27, macOS 27, visionOS 27, or watchOS 27, all four in beta too.

Those versions matter because Claude joins the framework as a server-side language model, and these are the releases whose Foundation Models framework supports such models. Test devices on earlier systems fall outside the requirements, so the lead needs to move them to the matching version 27 beta before testing the feature.